So that other researchers, including people outside the trial, can use a study's data after it ends, the de-identified and archived data move from the Data Coordinating Center, where they were analyzed and stored, to a Data Repository. Participants give permission for this transmission through the informed consent. This arrangement is the customizable example wording under Section 10.1.4, Future Use of Stored Specimens and Data, in FDA-Clinical-Protocol-Template.md from the clinical-trial-protocol skill in Anthropic's anthropics/healthcare repository.